**Briefing: Anthropic's guide to deploying Claude Cowork**

Anthropic has published a guide titled "Deploying Claude across your organization: How Anthropic uses Cowork." It appears among the resource guides on claude.com and is listed as a 35-minute read.

**What it is.** Anthropic describes the document as a practical guide for deploying Claude Cowork across a business. It contains three kinds of material: use cases, timelines, and lessons. The lessons come both from Anthropic and from other organizations.

**What it covers.** The guide walks through how to deploy Claude Cowork across a business function, meaning one area of a company's work, such as finance or sales. It addresses three topics:

1. Where to start.
2. How to structure a pilot, which is a trial deployment.
3. Best practices for scaling what works.

**Where the examples come from.** Four of Anthropic's own teams supply examples: finance, legal, sales, and product. This internal material matches the second half of the title, "How Anthropic uses Cowork." Alongside those teams, the guide draws on customers that are running Claude Cowork in production, so its examples are not limited to Anthropic's own use of the product.